Code that expects `model`, `product`, and `context_window` always to hold a value needs an update if it parses Claude Enterprise cost or usage data. For data starting November 1, 2026 (UTC), any of these fields may be `null`, and the integration has to accept that. The null values can come from two APIs that deliver Claude Enterprise cost and usage reports: the Claude Enterprise Analytics API and the Usage and Cost Analytics API.